**Listing Claude API user profiles with `enforcement_status[]=banned` gives me a 400. We send `user-profiles-2026-09-04` in `anthropic-beta`. Related?**

Yes, that beta is the cause. With `user-profiles-2026-09-04`, or any earlier user profiles beta, in the `anthropic-beta` header, the `enforcement_status[]` list filter returns a `400`. The same betas also leave `enforcement_status` and `enforcement_actions` out of user profile responses. Those are the fields that show whether Anthropic has restricted or banned a profile.

Take the user profiles beta out of the header, and leave any other betas you send in place. If you call the API through an SDK or the `ant` CLI, use the non-beta user profiles namespace, because some releases of the beta namespace add a user profiles beta by themselves.